How does a Java request connect Claude to an MCP server? It states the server and it adds a toolset that refers to the server by name. In the Anthropic Java SDK this is the MCP connector, a beta feature on `client.beta().messages()`. The server goes in with `.addMcpServer(...)`. The toolset goes in through the ordinary `addTool` call as a `BetaMcpToolset`:

```java
.addTool(BetaMcpToolset.builder().mcpServerName(...).build())
```